**Can an alert be lost when the server restarts?**

Before approving a rollout, an operations lead named Gabriel asks whether the team's agent could miss an alert, or act on one twice, when a server restarts overnight.

The answer under the MCP Events extension (Model Context Protocol SEP-3415, created 2026-10-05, status Final) depends on the event type. Delivery is at-least-once in poll, push and webhook modes when two conditions hold: the cursor (the opaque stream position) is backed by a durable upstream, and the client replays from its last known cursor on reconnect or restart.

Emit-only event types, whose server has no replay history, are at-most-once across server restarts, because the in-memory buffer and its cursors do not survive. Alerts of that kind can be lost.

Exactly-once is not a protocol guarantee. Gabriel's team gets it only through application-level deduplication by `eventId`, the identifier carried by each event.